The ticket at a car-sharing company read "pull our Claude organization's events into the security tooling" and was sized at one day, since the HTTP call looked simple. The developer who picked it up found that the call was the small part.

On Claude Platform this job belongs to the Compliance API, and a production integration has three design choices to make, all independent of the endpoints themselves:

1. **Consumption:** how the client reads the Activity Feed, the stream of `Activity` records. The options are periodic window polling or cursor-driven incremental reads.
2. **Correlation:** how the output lines up with the company's security information and event management (SIEM) system, for example by joining `actor.user_id` to the identity provider's stable user identifier.
3. **Retention:** where long-term copies of activity and content live.

The developer split the ticket into three decisions, each with its own tradeoffs to weigh before coding.